**Q: Got a warning that my `CLAUDE_CODE_AUTO_COMPACT_WINDOW` "isn't a usable size, so Claude Code ignores it". Is compaction misconfigured now? What applies?**

With the warning `isn't a usable size, so Claude Code ignores it`, the variable has no effect on your session. The auto-compact window, which determines how full the context gets before compaction, comes from the `--autocompact` flag, the `/autocompact` command or the `autoCompactWindow` setting. When none of those is set, Claude Code uses the default.

You can clear the warning in two ways. Give the variable a number:

```bash
CLAUDE_CODE_AUTO_COMPACT_WINDOW=200000
```

Alternatively, unset the variable if you'd like the flag, command, setting or default to decide.